Claude Tag, which is Claude working in a Slack workspace, can read the messages in the thread where someone mentions it. The mention doesn't have to come at the start of the conversation. If you write `@Claude` partway through a thread, Claude receives the thread's root message (the message that opened the thread) along with the earlier replies, and it uses them as context for your request.